Organizations that Anthropic has already set up on its admin console are the ones that can use the beta for configuring Claude Code and Claude for Excel, PowerPoint, Word, and Outlook there. The November 20, 2026 changelog entry is aimed at IT and admins and lists the account type as API. The console in question is the Enterprise Admin Console.